Keeping the always-present part of the context small is the goal when a Claude API agent takes on more capabilities, and the method is to load detail only on demand. Which pattern applies depends on what has grown. If the excess is tool schemas, with many tools available and few relevant per request, the answer is tool search. If the excess is instructions that matter only for particular tasks, the answer is Skills.